The truncation pattern in the mcp-builder skill's Node/TypeScript MCP server guide (anthropics/skills, for projects already on v1 of `@modelcontextprotocol/sdk`) runs when a result is longer than `CHARACTER_LIMIT`, the maximum response size in characters. It keeps about half the items, never fewer than one, sets `truncated` to true, and adds a `truncation_message` giving the item counts before and after and suggesting the `offset` parameter or filters.

```typescript
if (result.length > CHARACTER_LIMIT) {
  const truncatedData = data.slice(0, Math.max(1, data.length / 2));
  response.data = truncatedData;
  response.truncated = true;
  response.truncation_message =
    `Response truncated from ${data.length} to ${truncatedData.length} items. ` +
    `Use 'offset' parameter or add filters to see more results.`;
  result = JSON.stringify(response, null, 2);
}
```